Before touching any code, the lead engineer of a sales-email assistant asks what could block a move from Claude Opus 5 to Claude Fable 5.2 outright. The company's organization has a legacy zero data retention (Legacy ZDR) arrangement with Anthropic, which makes retention the first item to settle.

Claude Opus 5 is available under Legacy ZDR. Claude Fable 5.2 requires 30-day data retention and is not offered under Legacy ZDR unless Anthropic expressly authorizes it. On the Claude API, a request to it from an organization or workspace without 30-day retention fails with a 400 `invalid_request_error`.

The team has two ways forward: enable 30-day retention for the workspace, or confirm eligibility with its Anthropic account team. One of them comes ahead of every other migration step, including the change of model ID to `claude-fable-5-2`.